A developer opens a fresh coding session one morning and finds it in a different permission mode than yesterday, though she changed nothing. Her administrator had set **Auto mode** to **Allowed** on the Config page of Claude for Government the evening before.

That setting does more than make Auto mode selectable. Once it is allowed, new Code sessions in Claude Desktop 2.9939.2 or later start in Auto mode, and so do new interactive sessions in the Claude Code command-line tool 2.1.283 or later. Two conditions apply: the model must support Auto mode, and no other mode has been chosen.

If she prefers the earlier behavior, she chooses another mode for the session. By default, before an administrator allows it, members cannot switch to Auto mode at all, so an administrator should expect this change in starting mode when allowing it.